`cdk bootstrap` has to be run for the account and region combination before the Long-Horizon Coding Agent demo (anthropics/riv2025-long-horizon-coding-agent-demo) is deployed for the first time. Its `LEARNINGS.md` records that the first CDK deploy failed with this message:

```
SSM parameter /cdk-bootstrap/hnb659fds/version not found in <REGION>
```

The fix names the 12-digit AWS account number as `<ACCOUNT_ID>` and the target region as `<REGION>`:

```bash
cdk bootstrap aws://<ACCOUNT_ID>/<REGION>
```